**Q: Surely cutting the model's self-review at `max` effort hurts code quality? My manager wants Claude Sonnet 5.5 sessions cheaper and I'm wary.**

Testing on coding tasks at `max` effort showed no quality change with this system prompt text, which directs Claude Sonnet 5.5's thoroughness at `xhigh` or `max` toward the task itself:

```text
When the work the user asked for is done and its checks pass, stop and report. Don't start extra rounds of review or hardening on your own, and don't launch reviewer subagents unless the user asked for a review. If you think a deeper review is worth doing, say so at the end.
```

In those tests the model stopped launching reviewer subagents, and session cost fell by about a third. The main agent still starts review rounds on its own at times: they become less frequent but don't disappear.